**If I hook Claude up to Google Drive and Slack, those should work on my phone as well as my laptop, right?**

Right. Google Drive and Slack are examples of web-based connectors, and web-based connectors work wherever you use Claude: web, desktop, or mobile. A connector is what allows Claude to work with tools such as your apps and databases. The phone has an extra option, since on mobile Claude can also connect to device-specific apps like Maps and iMessage. The desktop app has its own addition too, in the form of desktop extensions, which are installed locally and give access to local file systems, browsers, and native applications.